**Human spot-check on a curated subset**

Human spot-checking means that a person grades a small, curated subset of a Claude app's eval cases by hand. It is the option for outputs where even a rubric is hard to write; whether a legal brief demonstrates sound reasoning is one such question. In that situation a handful of human grades may be worth more than a hundred grades from a model. The cost is frequency: relying on hand grading limits how often the eval can run.